**Enterprise Frontier Safeguards (EFS): what it combines**

Enterprise Frontier Safeguards, abbreviated EFS, is an Anthropic offering that joins two things. The first is zero data retention, abbreviated ZDR. The second is a set of safeguards for detecting misuse, which Anthropic describes as "state-of-the-art." EFS is defined by having both parts together: customers get ZDR along with misuse detection. It is rolling out in phases to eligible customers.